**Q: I've been using `github_repository` resources with Claude Managed Agents for a coding agent. Surely that still mounts the repo for me when the sandbox is on my infrastructure?**

It doesn't. The `github_repository` session resource belongs to cloud environments, where Anthropic manages repository mounting. In a self-hosted sandbox, where a worker program that you run executes the agent's bash and file tool calls, that resource is unavailable and mounting the GitHub repository is your responsibility.

A related feature goes away at the same time: repository skill discovery is also cloud-only in Claude Managed Agents (beta). Your skills do carry over when you switch environments, but repository skill discovery isn't available in the self-hosted sandbox. Plan for both changes before pointing new sessions at a `self_hosted` environment.